**Q: Our team has had Claude build dozens of slide decks and spreadsheets. I assumed the organization export would bundle them all up. Will it?**

No. The organization data export, which Primary Owners on Claude Team and Enterprise plans can run, leaves out the Word, Excel, PowerPoint, and PDF files that Claude creates. What you get is conversation data and user data.

To keep those decks and spreadsheets, users can download them from the chat while the files are still available. An Enterprise organization that uses the Compliance API may also be able to retrieve them that way. On a Team plan, have people save the files they want directly from their chats.